`text/plain`, stated explicitly as the content type of an upload, makes files such as .csv and .md usable with the Claude API and its citations feature. The option applies to files whose contents are plain text already. Formats that the `document` block does not support, like .docx and .xlsx, are a different case: they get converted to plain text, which is then included in the message content.